**Hand-written HTTP call to set Claude project tags returns 404. URL is right. Why?**

Look for the beta header first. Every request to Update Project Tags in the Claude Admin API (`POST /v1/organizations/apps/projects/{claude_project_id}/tags`) must include it:

```
anthropic-beta: ce-project-tags-2026-10-09
```

Without that header the response is `404`. The SDKs and the `ant` CLI add it for you, so it is easy to forget when you move to curl or your own HTTP client.

If the header is present, the other stated cause is access: a request from an organization that doesn't have access to project tags also returns `404`. The feature is in beta for eligible Claude Enterprise organizations.